A setup form for a bike-rental assistant has one field labeled "region," and the developer plans to use its value for the URL, the audit logs and the place where the model runs. Claude Platform on AWS treats those as two separate choices.

The AWS region that a workspace is bound to controls which gateway endpoint the client calls, with a hostname of the form `aws-external-anthropic.{region}.api.aws`. It also controls where AWS-side resources are scoped, namely IAM, CloudTrail and billing. It does not pin where model inference runs.

Inference location needs its own field. The developer sets `inference_geo` on each request (supported on Claude 4.6 and later models) or configures the workspace's `default_inference_geo`. The geographies are US, which stays within US data centers at a 1.1x pricing multiplier, and Global, at standard pricing. With neither setting present, requests use `global`.